# Habits to change when you use the Claude Console through Claude Platform on AWS

Claude Platform on AWS uses the standard Claude Console at `platform.claude.com`, but AWS takes over identity, API keys, and invoicing. Several routine tasks therefore start somewhere else.

**Getting in.** Entry is federated through AWS IAM. Assume a role that has `aws-external-anthropic:AssumeConsole`, visit the Claude Platform on AWS page of the AWS Console, choose **Admin** or **Developer**, and click **Sign in**. The AWS Console issues a JWT and redirects your browser to `platform.claude.com`.

**Adding a teammate.** The **Members** page doesn't apply, since AWS IAM manages access. A person's Claude Console user is provisioned just-in-time at first sign-in.

**Confirming where you are.** Look at the bottom-left of the sidebar for **Account managed by AWS**. After sign-in from the AWS Console, the Claude Console is scoped to your Claude Platform on AWS organization.

**Managing API keys.** The Claude Console's **API keys** page is unavailable. Use **Claude Platform on AWS → API keys** in the AWS Console.

**Checking Claude Code activity.** No **Claude Code** page exists here. Its usage shows on the **Usage** page.

**Reading the bill.** Invoices come through AWS Marketplace. AWS Cost Explorer displays an aggregated line item in Claude Consumption Units (CCU), so turn to the Claude Console **Cost** page when you want the breakdown by model and workspace.

**Capping spend.** The **Spend limits** page shows the limits in force. Signed in as Admin, you can set monthly limits there for the organization and for its workspaces.